Which line is mine? A developer at a construction firm stares at a dozen similar log entries after testing the site-permits tool, while other staff are using the payroll and equipment connectors through the same MCP tunnel in Claude Enterprise.

Two fields in each `request completed` line of the `mcp-proxy` log, the tunnel stack's proxy, answer the question. `request_host` carries the connector's hostname, so it tells one connector's traffic from another's. `status` carries what the MCP server responded.

If the permits connector's URL were `https://permits.abc123.tunnel.anthropic.com/mcp`, the developer would look for `permits.abc123.tunnel.anthropic.com` in `request_host`. On Docker Compose, within 2 minutes of the call:

```bash
docker compose logs --since 2m mcp-proxy | grep "request completed"
```

Once the matching line is found, its `status` value is the permits server's own response to the test call.